The shared persistent storage layer discussed in SEP-2322, the Model Context Protocol (MCP) proposal on Multi Round-Trip Requests created 2026-02-03, lets server instances match replies to server-initiated requests with ongoing tool calls. The proposal listed reliability and scaling drawbacks. The layer becomes a critical dependency and a potential single point of failure, so it must offer high availability, replication and backup. It also turns into a bottleneck that limits horizontal scalability, and distributing it geographically takes either expensive global replication or sticky routing.